The agent toolset is the set of built-in tools that a Claude Managed Agents agent uses. With Claude Managed Agents on Amazon Bedrock (beta), these tools run in a sandbox, and that sandbox is in one of two places: your own AWS account or your own machine. You pick the sandbox separately for each session.